**International soccer and individual sports in Claude's sports scores**

Sports scores, the capability for looking up sports data in the Claude apps, includes six international soccer competitions: the English Premier League, La Liga, Serie A, Bundesliga, Ligue 1 and the Champions League. It also includes tennis, golf, NASCAR, cricket and MMA. Detailed game stats are not available for golf or NASCAR. Claude currently displays all sports data as text on every platform, without a visual widget.